**What actually ends a streaming call in Go?**

*Which clocks are running once a Messages stream from the Anthropic Go SDK has begun, and how do I put a hard cap on it?*

By default, silence ends it. A stream that has started fails when 5 minutes pass without any data. The SDK's default 10-minute limits (the timeout for non-streaming Messages attempts and the wait for response headers) don't restrict how long a stream lasts in total.

Adjust the silence limit with `option.WithStreamIdleTimeout()`, on either the client or a single request. Zero removes it:

```go
client := anthropic.NewClient(
	option.WithStreamIdleTimeout(0), // no idle limit
)
```

A hard cap on the full call comes from Go's context: build one with `context.WithTimeout` and pass it to `client.Messages.NewStreaming()`.